An IT administrator at a logistics firm wants a nightly script to run tasks in the company's own Zoom account, with nobody present to log in.

According to the `zoom-oauth` skill of the partner-built Zoom plugin (in Anthropic's knowledge-work-plugins repository), this calls for Server-to-Server (S2S) OAuth, the two-legged flow in which no user is involved. It needs a Zoom Marketplace app, a Client ID, a Client Secret and an Account ID, and its grant type is `account_credentials`.

The token lasts 1 hour and has no refresh, so the script requests a new token when the old one expires. The skill's production pattern, `examples/s2s-oauth-redis.md`, caches the token in Redis, because S2S uses a single token for the entire account and ephemeral storage suits it. The administrator reads `concepts/oauth-flows.md`, then the Redis example, then `concepts/token-lifecycle.md`.